# Comparison: telling a self-hosted Claude Managed Agents server where your cloud resources are

Each cloud provider locates its resources differently, and the server's inference settings follow suit.

| Provider | Location setting | Required? |
| --- | --- | --- |
| `bedrock` | `inference.region`, an AWS Region | No. The server falls back to the Region that the AWS SDK's default chain finds. |
| `vertex` | `inference.region`, a location in Google Cloud's Agent Platform | Yes |
| `vertex` | `inference.project_id`, the Google Cloud project where calls are made | Yes, unless the Google credential names a project |
| `foundry` | `inference.foundry.resource` or `inference.foundry.base_url` | Set one, not both |

`inference.region` (`CMA_INFERENCE__REGION`) applies only to `bedrock` and `vertex`, while `inference.project_id` (`CMA_INFERENCE__PROJECT_ID`) applies only to `vertex`. A `vertex` settings file whose credential names no project needs both:

```yaml
inference:
  provider: vertex
  region: "<location>"
  project_id: "<google-cloud-project>"
```

Foundry is addressed by name or by URL. Given a resource name in `inference.foundry.resource` (`CMA_INFERENCE__FOUNDRY__RESOURCE`), the server calls `https://<resource>.services.ai.azure.com/anthropic`. When the resource sits behind another address, such as a proxy, put that URL in `inference.foundry.base_url` (`CMA_INFERENCE__FOUNDRY__BASE_URL`) instead. The URL ends in `/anthropic`.

```yaml
inference:
  provider: foundry
  foundry:
    resource: "<resource>"
  model_id_overrides:
    "<model-id>": "<deployment-name>"
```

The second example also shows a setting that all three cloud providers share, and only those three. `inference.model_id_overrides` maps a model ID to the exact ID that the provider expects, and on Foundry that is the name of a deployment. The map is accepted only in the settings file, with no environment variable equivalent.